**Q: Anything worth writing down before an admin login with Anthropic's `ant` CLI?**

Yes, record the name of your currently active profile. List the profiles first:

```bash
ant profile list
```

An asterisk marks the active one. You need that name because signing in to your Claude Console organization with `ant auth login --profile admin --admin` makes `admin` the active profile, including for your other shells. After that, the asterisk no longer points to the profile you were using.

With the name noted, you can restore things when the admin work ends. If the asterisk was on `default`, the command to switch back is `ant profile activate default`.